**Q: In the `ip-legal` plugin's portfolio register, what does a single deadline entry contain, and when do the dates get recalculated?**

Each asset in the register kept by the `/ip-legal:portfolio` skill (Anthropic's claude-for-legal repository) has a `next_deadlines` list. That list is computed, and it is refreshed when you run the skill with `--report` or with `--audit`. Every entry has six fields: `type`, `due_date`, `grace_end`, `basis`, `action` and `status`. The template's US trademark example looks like this:

```yaml
next_deadlines:
  - type: "§8 Declaration of Use"
    due_date: "[YYYY-MM-DD]"
    grace_end: "[YYYY-MM-DD or null]"
    basis: "5th-6th anniversary of registration"
    action: "File §8 Declaration of Use (or excusable nonuse)"
    status: "upcoming"
```

The computed dates are reference only and need confirming with the registry before anyone acts on them.